**Q: Our Claude Desktop devices are configured by a Claude apps gateway, and our provider isn't returning Auto mode verdicts. What can I change so sessions don't ask for that review?**

Set `autoModeEnabled` to `false` in the `desktop` block of each policy that serves the devices. This turns Auto mode off in Claude Desktop for everyone that the policy serves. It's the option to use because the Claude apps gateway, the gateway server included with Claude Code, doesn't let you turn off **Server-side Auto mode checks**, and it doesn't start if a `desktop` block holds `inferenceGatewayAutoModeServerChecks`.

One case remains: in Claude Desktop 19.28495.1 or later, sessions in the Claude tab in **Manual** mode still ask the model provider for the review.